**Optional headers on a skill version delete request**

A Claude API request that deletes one version of a skill may include up to three optional headers. Two of them take a string: `anthropic-version` and `anthropic-workspace-id`. The third, `anthropic-beta`, takes an array of AnthropicBeta values. This set of headers belongs to Delete Skill Version, which the beta API reference lists as `DELETE /v1/skills/{skill_id}/versions/{version}`.